The query for a Security posture read of the Compliance API Activity Feed is built at the start of a run and then left unchanged until the run ends. For the 4-hour look-back run it has this shape:

```text
query = activity_types[]=org_security_control_attestation_updated
      & created_at.gte={now - 4 hours}
      & order=asc
      & limit=5000
```

The `created_at.gte` value is computed in UTC and URL-encoded when the run begins. Every page request in that run then sends the same filters and the same `order`.